**Which headers go on a request to list organization invites, and is the version header mandatory?**

For the Claude API's List Invites endpoint (`GET /v1/organizations/invites`), `anthropic-version` is an optional string header, so it isn't mandatory. Anthropic's example call does include it, with the value `2026-10-21`, and it authenticates with a bearer token in the `Authorization` header:

```bash
curl https://api.anthropic.com/v1/organizations/invites \
    -H 'anthropic-version: 2026-10-21' \
    -H "Authorization: Bearer $ANTHROPIC_API_KEY"
```

The token in this command is read from the `ANTHROPIC_API_KEY` environment variable and follows the word `Bearer`. Keep the double quotes around that header so that the shell expands the variable. A successful call returns status 200 with the organization's invites in `data`.